Raj runs a legal-drafting product and has been tallying each client firm's Claude usage by hand to invoice it later. One firm would rather pay Anthropic directly.

The beta Messages API supports this with `billing_policy`, which declares the organization billed for a request. Raj names the firm's user profile in the `anthropic-user-profile-id` header and adds this to the body of `POST /v1/messages`:

```json
"billing_policy": {"type": "billing_policy", "bill_to": "user_profile"}
```

The customer behind that profile is then billed instead of Raj's organization. Two conditions must hold: the customer has linked an Anthropic organization to the profile, and has allowed Raj's organization to bill it. If either is missing, the request is rejected rather than billed to Raj. Message Batches does not currently support this option.